**Q: Surely I have to pick one: either the Zoom Windows SDK renders my meeting video or I take raw frames. They can't coexist in one app, can they?**

They can. The Zoom Meeting SDK for Windows supports a hybrid custom UI, and SDK rendering and raw-frame capture can run simultaneously in the same application. The partner-built Zoom plugin's Meeting SDK (Windows) skill, in anthropics/knowledge-work-plugins, gives the recipe:

1. Initialize with `ENABLE_CUSTOMIZED_UI_FLAG`, which enables Custom UI mode.
2. Create an `ICustomizedVideoContainer` for the main view, where the SDK renders and you handle layout.
3. Also call `createRenderer()` and `subscribe()` to get raw data on specific users.